Claude Platform on AWS serves the Get Skill Version endpoint from `aws-external-anthropic.$AWS_REGION.api.aws`. The curl request is signed with SigV4 through the `--aws-sigv4` option, passes the AWS access key ID and secret with `--user`, and adds the `x-amz-security-token` and `anthropic-workspace-id` headers. `$SKILL_ID` names the skill and `$VERSION` names the version.

```bash
curl https://aws-external-anthropic.$AWS_REGION.api.aws/v1/skills/$SKILL_ID/versions/$VERSION \
    -H 'anthropic-version: 2026-10-21' \
    --aws-sigv4 "aws:amz:$AWS_REGION:aws-external-anthropic" \
    --user "$AWS_ACCESS_KEY_ID:$AWS_SECRET_ACCESS_KEY" \
    -H "x-amz-security-token: $AWS_SESSION_TOKEN" \
    -H "anthropic-workspace-id: $ANTHROPIC_AWS_WORKSPACE_ID"
```